Typing `/` in a Claude prompt lets a user trigger a plugin's workflow directly from the slash menu. The same stored knowledge can also load with no command, when Claude finds that its description matches what the user is working on. These units of knowledge and workflow inside a Claude plugin, the group of files that teaches Claude a job, are called skills. Their size varies widely, from a brief formatting preference to a full methodology or a structured workflow.